`.asResponse()` and `.withResponse()` are the two Anthropic TypeScript SDK methods for reaching the raw `fetch()` `Response` behind an `APIPromise`, the promise that most SDK methods return. They differ in whether they parse the body, but they treat failures alike. If the Claude API answers with an error status, each of them throws an `APIError` instead of returning the response.